Olumide publishes a Claude Code plugin that connects to his company's ticket tracker. It needs a server address and an access token, and his install guide asks people to edit files by hand. Half of his support questions come from typos in that step.

Plugin options remove the manual edit. Claude Code 2.1.83, released March 25, 2026, made them available externally under `manifest.userConfig`, so plugins could prompt for configuration at enable time.

Olumide declares the address and the token as options in `manifest.userConfig`, and users are asked for them when they enable the plugin. He marks the token with `sensitive: true`. Values marked that way were stored in the keychain on macOS and in a protected credentials file on other platforms.